`{ type: 'user.interrupt' }` is the event object that stops a running Claude Managed Agents session. With the TypeScript SDK, it goes in the `events` array, and the session ID is the first argument:

```ts
await client.beta.sessions.events.send(sessionId, {
  events: [{ type: 'user.interrupt' }],
});
```

The event jumps ahead of pending user messages and forces the session into `idle`, unless the session is paused at its budget, where it is ignored. In a multiagent session, leaving out `session_thread_id` interrupts every non-archived thread, the primary included.